**Timeline: one session with Claude Code's diff pane**

This example follows the built-in `diff` mod, which shows a session's uncommitted changes beside the transcript. The session starts in a git repository, in the fullscreen layout, with file checkpointing on. The terminal is 150 columns wide, and the person has never chosen to keep the pane open or closed.

**A shell command runs.** Nothing opens, because a shell command never makes the first ask for the pane.

**A subagent edits a file.** The pane stays shut, since a subagent's edit does not make the first ask either.

**The main loop makes its first successful edit.** This is the trigger. A person with no earlier choice needs 144 columns, so 150 is wide enough and the pane can open by itself. At 120 columns it would have opened only for someone who kept it open before, whose threshold is 110. Someone who had closed it would be left alone at any width, and a session started in no repository, or on a surface that does not report its layout, would see nothing open.

**Claude keeps working.** As further edits land and shell commands run, the pane refreshes.

**The person commits from another terminal.** The open pane polls the repository's HEAD, so the commit shows. A checkout made elsewhere would be picked up the same way.

**The person presses a file's ask button.** That file is now armed, and its hunks, the blocks of changed lines, travel with the next prompt as context.

**The person sends a second prompt.** The hunks are not attached again, because arming applies once. Files viewed from a past turn offer no ask button at all.